**A negative coordinate or a `chrome:` URL arrives as written**

Nothing upstream rejects this call before it reaches your code:

```json
{
  "type": "tool_use",
  "id": "toolu_01Ez4kLb1nQ2vXo8sJ9pWm3c",
  "name": "hover",
  "toolset_name": "browser",
  "input": { "target": { "type": "coordinate", "x": -20, "y": 300 } }
}
```

Claude is told about input bounds and output conventions, but the API enforces neither. It also doesn't screen URLs, so a `chrome:`, `data:`, `file:`, or `javascript:` address isn't stopped for you. Testing coordinates against the viewport, applying the conventions, and allowing only `http` and `https` are duties of your executor for the browser use tool (`browser_toolset_20260801`).